A nurse reviewer spends his days on flags that rules raise but cannot settle, such as a clinic that bills far above its peers and may simply treat sicker patients. The fraud-detection skill in Anthropic's Claude for Healthcare plugin assigns such questions to its second stage, Adjudicate, where Claude acts as a judge on each finding.

Adjudicate covers four gray-area detectors: D2 unbundling, D4 medical-necessity, D7 outlier and D13 global-period. The skill's README gives examples of the judgment calls involved: whether a pair of services billed with modifier 59 was clinically distinct, whether a utilization outlier is explainable by case mix, and whether a secondary diagnosis satisfies the Local Coverage Determination (LCD).

The nurse can read the adjudicator's reasoning in each provider's referral packet. It is input for human review and is not a determination of fraud.